The `dcf-model` skill in Anthropic's financial-services GitHub repository computes the weighted average cost of capital (WACC) using weights taken from enterprise value (EV):

```
Equity Weight = Market Cap / EV
Debt Weight = Net Debt / EV
WACC = (Cost of Equity × Equity Weight) + (After-tax Cost of Debt × Debt Weight)
```

The debt weight is based on net debt, meaning total debt less cash, and the debt cost used is the after-tax figure. Each cost is multiplied by its weight and the two products are added.